**Two models, very different loads, one pair of token boxes?**

*In the Request higher limits form for Claude Models on Google Cloud (Anthropic managed), I picked two models and was going to enter their combined daily token counts, cache reads included.*

That needs three corrections. First, **Peak tokens per minute** wants your peak per-minute **Input** and **Output**, not totals for a day. Second, subtract tokens read from the cache from **Input**, because for most models they aren't counted toward input-token limits. Third, don't add the models together: what you enter applies to each selected model. When one model needs its own figures, write them in the next field, **What are you building, and why do you need higher limits?**